**Five mistakes to avoid at the edges of the Anthropic Go SDK**

*Sending a query parameter with the body option.* An undocumented request parameter is one the SDK's types don't cover, and the right option depends on its destination. `option.WithQuery()` writes to the query string, and `option.WithJSONSet()` writes to the JSON body.

*Rebuilding an object to add one nested key.* The first argument of `option.WithJSONSet()` is an sjson path, in the syntax of github.com/tidwall/sjson, so it can point below the top level of the body:

```go
option.WithJSONSet("data.last_name", "Doe")
```

That option places `last_name`, with the value `"Doe"`, inside the body's `data` object.

*Giving up on a response property that the struct lacks.* The value is still reachable by name. If `message` is a response struct, for example the result of `client.Messages.New()`, then `message.JSON.ExtraFields["my_field"].Raw()` yields the raw JSON of `my_field` as a string.

*Staying on an earlier major version while expecting Claude API version `2026-10-21`.* The first release to use that API version is 2.0.0. Go code reaches it through major version 2, which has its own module path:

```bash
go get github.com/anthropics/anthropic-sdk-go/v2
```

*Treating every public identifier as stable.* Some library internals are technically public, yet they are neither intended nor documented for external use. Backward-incompatible changes to them may arrive in a minor version, so code that builds on them can break without a major upgrade.